**Playground, formerly Workbench**

Playground took over from Workbench in the Claude Console on August 18, 2026, and is reached at platform.claude.com/playground. It supports every parameter of the Messages API. Its templates demonstrate API features, among them code execution and web search. Each run displays two things: the full SDK request and the response that the API returned. The display is meant to help developers understand the Claude API and build with it.